The `/callback` route in the Zoom plugin's User Authorization OAuth example, after exchanging the authorization code, reads `access_token` and `refresh_token` from the token response. It passes both to `saveUserTokens` under the session's user ID, with a comment saying to store them securely (encrypted) per user. The exchange runs inside a `try` block, and a thrown error leads to HTTP 500 with the text "Token exchange failed".

```javascript
  const { access_token, refresh_token } = response.data;

  // Store tokens securely (encrypted) per user
  await saveUserTokens(req.session.userId, {
    access_token,
    refresh_token
  });

  res.send('Authorization successful!');
} catch (error) {
  res.status(500).send('Token exchange failed');
}
```